For local testing, the shortest route to a working Anthropic MCP tunnel (the link between Claude and an MCP server in a private network) is the quickstart run with Docker Compose and credentials supplied by hand. One slash command in the mcp-tunnels plugin takes that quickstart end to end on your machine: `/create-docker-mcp-tunnel`. Type it alone, or follow it with a deployment directory, for example:

```
/create-docker-mcp-tunnel ~/work/my-tunnel
```